The `--profile` flag lets the latest Claude Platform `ant` CLI use a stored profile even while `ANTHROPIC_API_KEY` or `ANTHROPIC_AUTH_TOKEN` is set:

```bash
ant --profile other-ws models list
```

API requests from such a command ignore both variables. If `ANTHROPIC_CUSTOM_HEADERS`, the variable for custom headers, contains an `Authorization` line or an `X-Api-Key` line, the requests drop it as well. These rules don't apply when a key or token is piped to the command.